**Worked example: a sandbox that does not start**

Suppose that a developer runs a session through the beta Managed Agents API on Amazon Bedrock. The session has an `s3_mount` resource, and no sandbox is running. The developer sends a user message with Send Events:

```
POST /anthropic/v1/sessions/{session_id}/events
```

The request succeeds. That result says nothing certain about the sandbox, because in a session with an `s3_mount` or `s3_object` resource the request does not wait for it, and succeeds even when the sandbox does not start.

To learn what happened, the developer reads the session's events with List Events or Stream Events:

```
GET /anthropic/v1/sessions/{session_id}/events
GET /anthropic/v1/sessions/{session_id}/events/stream
```

A `session.error` event appears, reporting a failed mount. In a session of this kind, `session.error` events also report a failed copy or a `working_directory` that cannot be created, and they can report other causes. The developer's error handling therefore needs to allow for more than those three cases.

Should the message be sent a second time? It should not. The session keeps the messages it accepted if the sandbox does not start.

Now change the setup so that the session has no S3 resource and no S3 skills folder. The same Send Events call can then wait for the sandbox, and it can fail if the sandbox does not start. In that setup the developer has to be ready for a failure of the request itself.